**The minimum body for a new Managed Agents agent**

Two pieces of information are enough to satisfy the body of a request that creates an agent in Claude Managed Agents (beta, header value `managed-agents-2026-04-01`): the model to run and a label that people can read. The label cannot be empty and cannot exceed 256 characters. An explanation of the agent's job, up to 2048 characters, may be added but can be skipped. In the Claude API's Create Agent call, `POST /v1/agents`, these fields are `model`, `name` and `description`.

```json
{"model": "claude-sonnet-5-6", "name": "Changelog drafter"}
```